For a salary lookup feature on a job board, the developer moves from `web_search_20250305` to `web_search_20260318`. The analytics code that tallies response blocks by type starts filling its "unknown" bucket with `code_execution_tool_result`, a name that nobody on the team expected from a search feature.

This is normal for the newer web search versions in the Claude API. A `code_execution_tool_result` block holds code execution output, and it is possible when another tool in the request lists code execution in its `allowed_callers`. `web_search_20260209` and later versions list it there by default, so the version change alone explains the new blocks.

The job board should treat `code_execution_tool_result` as a known type that may appear in any response to such a request. If the block contains an `encrypted_code_execution_result`, that result carries `encrypted_stdout` in place of `stdout`.